**Different preview options for threads?**

*Do thread streams in a Claude Managed Agents multiagent session need their own query parameter for incremental text? I couldn't guess the name.*

There is no new name to learn. Every session thread in a multiagent session has its own event stream, and it takes the same `event_deltas[]` parameter as the session-level stream. The accepted values also match: `agent.message` and `agent.thinking`. Repeat the parameter once per event type, and expect a 400 error for any other value.

`agent.message` gives you an `event_start` followed by `event_delta` text fragments. `agent.thinking` yields only the `event_start`, signaling that a thinking block has begun. The feature is in beta under the `managed-agents-2026-04-01` header, and opting in applies per connection, so add the parameter to each stream you open.